Claude Desktop 6.6395.0 is the earliest version that offers to keep a renamed or moved folder connected to a cloud session that Anthropic hosts. Later versions have the prompt too. That number doesn't apply where an organization hosts sessions on its own servers, because that setup needs a newer version of Claude Desktop. In both cases the prompt is a Mac feature that requires macOS 14 or later.